# Annotated diff: a Claude Opus 4.6 request body rewritten for Claude Fable 5.2

The lines below leave a Messages API request when it moves from Claude Opus 4.6 to Claude Fable 5.2. The numbers are sample values.

```diff
- temperature: 0.3
- top_p: 0.9
- top_k: 40
- thinking: {type: "enabled", budget_tokens: 8000}
+ model: "claude-fable-5-2"
```

**Sampling.** All three sampling parameters, `temperature`, `top_p` and `top_k`, are removed from code written for Claude Opus 4.6 or earlier.

**Thinking budget.** The fixed `budget_tokens` allowance goes away, and Claude Fable 5.2 returns a 400 error if it is sent. An effort level takes its place. Effort is the parameter that controls how deeply the model thinks. Deleting the `thinking` line doesn't switch thinking off: Claude Fable 5.2 applies adaptive thinking, in which the model determines when and how much to think, to a request with no `thinking` field. Those tokens are billed as output, and lowering `effort` reduces them.

**What the diff doesn't show.** `max_tokens` is untouched above, yet it needs a second look for two reasons. It covers thinking plus response text on Claude Fable 5.2, and the same text can take more tokens than it did on Claude Opus 4.6. Recount the prompts first, and then adjust `max_tokens` and any compaction triggers. The field is `maxTokens` in the Java and PHP SDKs and `MaxTokens` in C# and Go.

**Steps inherited from the Claude Opus 4.7 group.** Claude Opus 4.6 code also counts as "4.7 or earlier". Drop any context-window beta header. If the application changes its instructions by rebuilding the conversation history, it should send a mid-conversation system message instead.